**One of our custom tools is slow, and occasionally its result gets a 400 during a Managed Agents workflow. Should I retry?**

Look at the thread before deciding. In Claude Managed Agents (beta), the server archives the threads of a workflow run (the background execution of the agent's multi-agent program). After a thread is archived, a result for one of its calls does nothing and can come back as 400. When you get that 400, find the call's thread in the session's thread list. A status of `terminated` means the result was too late, and you should discard it.

Late tool confirmations fail more quietly. They return 200, so a successful response to a confirmation isn't evidence that the tool ran.